Sofia, a QA analyst, has drafted a multi-line bug description for Claude Code and now needs to add a sentence at the end of one line, slip a new line above another, and select a block of text. Holding arrow keys for each edit is slow.

Claude Code's vim editor mode, turned on via `/config` → Editor mode, has a single key for each of these, pressed from NORMAL mode:

| Key | Result |
| :- | :- |
| `i` / `a` | Insert before / after the cursor |
| `I` / `A` | Insert at the beginning / end of the line |
| `o` / `O` | Open a line below / above |
| `v` | Start a character-wise visual selection |
| `V` | Start a line-wise visual selection |

Sofia presses `A` to extend a line, `O` to add one above, and `V` to select whole lines, with `Esc` between edits to return to NORMAL mode.